Each December, a toy retailer's script reads the instructions of a Claude Tag Bundle, appends holiday shipping deadlines, and saves the result. The developer wants the save to fail if a support lead edited the text in between, and goes looking for a version check.

The Claude Tag API (beta, for Claude Enterprise organizations) has none: no request accepts a precondition. When two callers change the same setting or the same Bundle's instructions, timing decides the result.

If the changes arrive in sequence, the last write wins. The script's save would replace whatever the support lead changed after the script's read. If the other change lands while the script's request is still running, that request can come back with a `409` conflict error.

The script therefore needs a handler for `409`, and it cannot count on that error to catch an edit that finished earlier.